**I submitted a bug with `/bug` in Claude Code and got "Couldn't send feedback". I figure it probably arrived anyway and only the confirmation got lost. Safe to assume?**

Assume the opposite: treat the report as not received. Any Claude Code message that begins with `Couldn't send feedback` tells you the feedback service didn't confirm your submission. This applies to reports sent from the `/feedback`, `/bug`, or `/share` dialog.

Read the text after those words to decide what to do next, since it may give the reason. A typical example:

```text
Couldn't send feedback (couldn't reach the service). If it keeps failing, you can file at https://github.com/anthropics/claude-code/issues instead.
```